Kwame coordinates volunteers for a food bank and almost never opens Apple's own mail or texting apps. His drivers are on WhatsApp, the staff use Slack, and donor emails go through Gmail. He assumed that drafts from Claude would have to be pasted over by hand.

The Claude iOS app works with third-party apps as well as Messages and Mail, on all Claude plans. A drafted message can be handed to messaging apps such as WhatsApp, Slack, Messenger or Signal. A drafted email can open in another email platform such as Gmail or Outlook, with the subject and the content pre-filled. Kwame asks Claude for the draft, checks the preview, and taps the message card in the conversation. He then reviews the pre-filled text in the app, edits it if needed, and sends it himself.